Who decides the amount of thinking? On earlier Claude models it could be set manually through `budget_tokens`, a mode called extended thinking. With Claude Opus 5 (`claude-opus-5`) the model makes that decision, guided by an effort value that is `high` on the Claude API unless the developer picks another. The name for this model-decided approach is adaptive thinking.